Two internal tools, each with its own Enterprise Admin API key, can slow each other down on the beta Claude Tag API for Claude Enterprise organizations. If one tool sends heavy `GET` traffic, the other has fewer reads left, and the same holds for `POST` and `DELETE` traffic. The cause is that the read budget and the change budget are shared by all of an organization's keys. The organization's other Admin API limits are separate from these two budgets.